Should 6 engineers who deploy a monolith 40 times a week break it into microservices, answered in under 200 words? That question is the example input in Anthropic's effort sweep, the Claude API test that repeats a prompt at each effort level and compares tokens and time. A developer building a recipe assistant would swap it for requests that the app really receives, because counts depend on the prompt. Reviewing what Claude wrote at each level belongs to the test as much as the numbers do.